**Two places to write the opening instruction: SDK call or `ant apply` file**

Every session that a Claude Managed Agents scheduled deployment (beta) launches needs something to act on. That something is the initial event, and a deployment must have at least one. It can be a `user.message` or a `user.define_outcome`. Where the text of a `user.message` lives depends on how the deployment is defined.

| Approach | Where the instruction goes |
|---|---|
| Python SDK | Inside the `initial_events` list, as an event with text content |
| Deployment file for `ant apply` | In the body of the file, below the frontmatter; that text becomes the `user.message` |

In Python the event is spelled out in full:

```python
initial_events=[
    {
        "type": "user.message",
        "content": [{"type": "text", "text": "Run the weekly compliance scan."}],
    },
]
```

With `ant apply`, the same sentence would simply be typed under the frontmatter block at the top of the file. Whatever sits there is what the agent receives at the start of each scheduled session.

The instruction is only one of the required parts. A deployment also needs agent configuration, environment configuration and a schedule. The Python SDK takes them as `agent=agent.id`, `environment_id=environment.id` and `schedule={...}`, next to a `name`.

An instruction often refers to material the agent should work with, and a deployment can optionally bring files, GitHub, memory stores and vaults. The environment decides what is possible. A prompt that depends on a `file` or `github_repository` resource needs a cloud environment. A self-hosted environment can take memory stores, attached through the API or the SDK, since the deployment form in the Claude Console does not currently offer them for self-hosted environments.